**Q: New to the Zoom Video SDK on Linux here. Where do I say whether my bot joins with video on and audio connected? Also, I saw "autoLoadMutliStream" in an example. Should I fix that spelling?**

Those choices go on the `ZoomVideoSDKSessionContext` that you pass to `joinSession`. The Zoom plugin's video-sdk/linux skill, part of the anthropics/knowledge-work-plugins repository, turns local video on, connects audio and leaves the bot unmuted:

```cpp
session_context.autoLoadMutliStream = true;
session_context.videoOption.localVideoOn = true;
session_context.audioOption.connect = true;
session_context.audioOption.mute = false;
```

The video setting sits under `videoOption`, and the two audio settings sit under `audioOption`. On the spelling, the skill's code writes the field as `autoLoadMutliStream`, with "Mutli" where you would expect "Multi", and sets it to `true`.